**App-made Git traffic for local Code sessions**

Git fetches and pushes that the Claude Desktop on 3P app makes by itself over HTTP or HTTPS for local Code sessions follow the pinned proxy key, if one is set. The pinned key is `egressProxyUrl` or `egressProxyPacUrl` in managed configuration. This behavior applies in Claude Desktop 20.24353.0 or later. Claude Code managed settings take precedence over the pinned key for this traffic.